**Calling Get Slack Workspace with curl**

Get Slack Workspace is the beta Claude API endpoint that returns one Slack workspace connected to Claude Tag, with its settings. A curl request to it looks like this:

```bash
curl https://api.anthropic.com/v1/organizations/claude_tag/slack_workspaces/$ID \
    -H 'anthropic-version: 2026-10-21' \
    -H 'anthropic-beta: experimental-claude-tag-2026-10-21' \
    -H "Authorization: Bearer $ANTHROPIC_API_KEY"
```

`$ID` holds the workspace identifier, which starts with `slws_`. The API key in `$ANTHROPIC_API_KEY` travels as a bearer token in the `Authorization` header.